**Q: Am I right that `whiteboard_content:read` and `whiteboard_content:read:admin` map to the same Zoom APIs?**

Yes. In the classic OAuth scopes reference that ships with the partner-built Zoom plugin for Claude (anthropics/knowledge-work-plugins repository), both scopes have the same five APIs:

- List whiteboards sessions
- List whiteboard sessions activities
- Download Whiteboards activity file
- Get whiteboard export generation status
- Download whiteboard export

What differs is the description of each permission. `whiteboard_content:read` is for viewing and exporting whiteboard content, while `whiteboard_content:read:admin` is for viewing and exporting the content of the account's whiteboards.